**API routes of the road trip planner quickstart**

The road trip planner quickstart (`managed-agents/roadtrip-planner` in anthropics/claude-quickstarts) requires `@anthropic-ai/sdk` ≥ 1.0.0 and exposes four API routes in front of a Claude Managed Agents session. `/api/session` creates or resumes the session behind the browser's cookie and returns the event log. `/api/stream` proxies the session's SSE tail. `/api/chat` sends one `user.message`. `/api/interrupt` sends `user.interrupt` for the stop button.